Browser calls may still be in flight when a driver is shut down, and they should be waited for before the developer's backend is closed. In the Anthropic TypeScript SDK's beta browser toolset (`browser_toolset_20260801`), the base class already does this waiting in its own close method. A driver that adds cleanup for its backend therefore puts that cleanup after `await super.close()` in its `close()` override.

```ts
override async close() {
  await super.close();
  await this.backend.close();
}
```